A philosophy master's student keeps getting into long hallway debates about what AI means for schools and for public life. He wants to turn those arguments into regular gatherings, but he assumes a tech company's student roles are reserved for programmers.

Claude Campus Conversations, the grad student track of Anthropic's Claude campus program, is open to him. It is meant for STEM or humanities master's students passionate about ensuring AI has a positive impact on education and society. Its leaders host discussion groups and events with fellow students on the big questions in AI and society. They help students build AI fluency by creating spaces where students showcase and discuss their Claude builds. They also visit the Anthropic office and connect with the global ambassador community. The program is closed for Fall 2026.